Fourteen models can pace an agentic loop against an advisory token allowance on Microsoft Foundry (hosted on Anthropic) and on Claude Models on Google Cloud, in both its Google managed and Anthropic managed forms. They are Claude Haiku 5.5; Claude Sonnet 5.5 and 5.6; Claude Opus 4.7, 4.8, 5, 5.5 and 5.6; Claude Mythos 5, 5.1 and 5.2; and Claude Fable 5, 5.1 and 5.2. On these three platforms the capability comes from task budgets, a beta feature of the Messages API.